**Strange one: Claude for Intune works fine for our people at home, but in the office or on the VPN they're signed out right after logging in. What would cause that?**

When the sign-out happens only on your company network or VPN, look at how that network treats Microsoft Intune traffic. Check two things. First, the network has to allow Microsoft Intune's endpoints. Second, it must not inspect the TLS traffic going to those endpoints. If Claude for Intune signs employees out every time regardless of network, investigate the Intune and Entra setup instead: either no app-protection policy applies to the employee, which is the most frequent cause, or Microsoft Entra admin consent is missing.